Version 10.4.0 of the Anthropic C# SDK, released on 2025-11-25, added client support for .NET Standard 2.0. This was the only feature listed for the release, and no breaking change was listed with it. It came one day after version 10.3.0, which had added support for Claude Opus 4.5, and it was followed by version 11.0.0 on 2025-12-01.